A session in Claude Managed Agents, which is in beta, is a stateful resource. Its transcript persists until you delete it. This persistence is noted with the product's data handling status: Managed Agents is not eligible for zero data retention (ZDR), apart from self-hosted Managed Agents under Legacy ZDR. Sessions correspond to the `/v1/sessions` endpoint.